To learn why Claude Code's Bash sandbox failed its startup check, leaving Claude's commands to run without sandbox limits by default, you can ask Claude Code for the reason. This works in v2.1.327 and later versions. The cause, for instance bubblewrap not being installed, appears on a line labeled **Sandbox not running**, which you see by typing the `/status` command.